A sales engineer has just joined a fabrication company that uses the Claude for Manufacturing plugin. A customer inquiry is waiting, and he is unsure what to type to get the full pricing workflow started.

He does not need to memorize a command, because the plugin is designed so that a person describes the need and the right skill picks it up. The skill for this job is `rfq-to-quote`, which takes an RFQ (request for quote) through to a drafted quote. Its description lists four phrases that should trigger it: "run the RFQ chain," "take this RFQ all the way to a quote," "quote this end to end," and "quote this from the drawing." It is also meant for the case where someone names an inquiry and asks for the full workflow, so naming the customer's request and asking for the whole process works too.